**Q: I've run on-call rotations for years and my first concern is change control. In the On-Call Kit, who is allowed to modify what?**

Anthropic's On-Call Kit sorts everything into four kinds of content, each with its own rule.

Skills, which describe how to investigate, report and hand off, live in `skills/`; humans change them by pull request, with Claude proposing. Policy, meaning thresholds, routing and severity in `ONCALL.md`, is changed by humans only, also by pull request. Routines are scheduled instructions that tell Claude when and where to run standing work; they live in the Slack channel, and anyone in the channel changes them by saying so there. Memory covers `lessons.md` and `paging-log.md`, which Claude appends to directly and humans prune, plus channel memory held on Anthropic's side.